mcp-server-fhir (anthropics/healthcare) needs no install to run, and its development commands use bun:

```sh
bun run dev      # node stdio, straight from src/ — no build

bun install      # devDeps, for the two below
bun test         # unit + security tests
bun run check    # tsc --noEmit typecheck (JSDoc types over .mjs)
```

`bun install` only fetches the typecheck and test devDependencies. Among them is `@medplum/*`, which stands up a fake FHIR server for the HTTP tests.